Every prospect's engineers want to try Nadia's payments product themselves, and each request means another live call that only she can run. Anthropic's Founder's Playbook for AI-native startups argues that Scale-stage buyers expect to evaluate a product technically, so a Loom video and a sales deck no longer suffice. It says Claude Code can build the product marketing infrastructure that fills this gap: interactive demo environments, integration documentation, sandbox tenants, API references, and technical one-pagers. The playbook adds that this infrastructure lets the go-to-market motion run asynchronously while the founder is busy elsewhere. In its words, "a well-built demo environment closes deals while you're in board meetings." Nadia can have Claude Code build a demo environment and a sandbox tenant for those engineers to evaluate.